For most applications on the Zoom Video SDK for Windows, the Zoom plugin's Windows API reference recommends letting the SDK draw video straight into the application's own window, identified by its handle (HWND). Drawing begins when the application calls `subscribeWithView(hwnd, aspect, resolution)` and ends when it calls `unSubscribeWithView(hwnd)`. The aspect ratio can be altered through `setAspectMode(aspect)` and the resolution through `setResolution(resolution)`. The interface that provides this SDK rendering is `IZoomVideoSDKCanvas`.

```
subscribeWithView(hwnd, aspect, resolution) → ZoomVideoSDKErrors
unSubscribeWithView(hwnd)                   → ZoomVideoSDKErrors
setAspectMode(aspect)                       → ZoomVideoSDKErrors
setResolution(resolution)                   → ZoomVideoSDKErrors
```